**Q: I'm new to all this and I'm on Windows. I'd like to try the clangd-lsp plugin in Claude Code for my C homework, but how do I get clangd onto my computer?**

You have two options, both given in the clangd-lsp plugin's README. One is to download it from the LLVM releases page on GitHub, at github.com/llvm/llvm-project/releases. The other is to install it from the command line with `winget`:

```bash
winget install LLVM.LLVM
```

Either route is for getting clangd, the C/C++ language server that the clangd-lsp plugin provides to Claude Code. The `winget` package identifier is `LLVM.LLVM`. If you want more help, the README links a Getting Started Guide at clangd.llvm.org/installation.